Yuki maintains a status card that her Claude Code extension draws, and three other teams have each copied her code to change its colors or add a field. Every fix she makes has to be carried into three forks.

Claude Code 2.1.333 (November 30, 2026) added `$.ui.render` for this kind of sharing among mods, the plugin code that extends Claude Code through `$` calls. With `$.ui.render`, a mod draws a component that other mods can wrap, restyle or replace. Yuki draws her card that way, and the other teams adjust it from their own mods.

She also wanted her command to look distinctive in the menu that lists slash commands. The same release added `CommandRow`, which lets mods draw a command's slash menu label.